**The `claude/channel`, `claude/channel/permission` and `tools` capabilities**

`claude/channel`, `claude/channel/permission` and `tools` are capability keys that a Claude Code channel declares in its MCP `Server` constructor. A channel is an MCP server that pushes events into a Claude Code session. `claude/channel` registers the notification listener, `claude/channel/permission` opts in to permission relay (forwarding tool approval prompts to the remote side), and `tools` lets Claude discover the reply tool. Channels are in research preview, and Team and Enterprise organizations must explicitly enable them.

```ts
import { Server } from '@modelcontextprotocol/sdk/server/index.js'

const mcp = new Server(
  { name: 'webhook', version: '0.0.1' },
  {
    capabilities: {
      experimental: {
        'claude/channel': {},
        'claude/channel/permission': {},
      },
      tools: {},
    },
  },
)
```